A **Public** link, the sharing option for Claude Code sessions on Max, Ultra, and Pro plans, changes its rules if you later upgrade your plan to Team or Enterprise. From then on the link follows the rules for Enterprise and Team accounts, where sharing is aimed at members of your claude.ai organization and cloud sessions require access to each private repository. Recipients may therefore lose the ability to open it.